Imagine a Go service built on the Claude API SDK's beta tool runner that gains a tool for deleting files, and the team wants someone to confirm each deletion. Rewriting the service as a manual tool loop isn't necessary. Since the runner is already in use, the approval can be gated in the function that executes the tool, which is the tool's handler.